A script at a trivia-quiz app is meant to send an automatic "got it, looking into this" whenever a flagged case shows up, with a real answer to follow from a person later.

That design conflicts with how the Safety Cases API works on Claude Models on Google Cloud (Anthropic managed). The route for answering is:

```
POST /v1/compliance/review/cases/{id}/respond
```

Responding to a Safety Case closes it, so the automatic note would close each case as soon as it was sent. The developer drops the acknowledgment and calls the route only when the real response is ready.

The caller needs the IAM permission `complianceReviewCases.update`, which only `roles/claude.admin` includes among the predefined roles. Google Cloud records the `respond` route in Admin Activity audit logs, unlike the API's read routes, which go to Data Access logs that are off by default.